Hoping for a quick fix, the developer of a crossword-clue generator copies a Google access token into `ANTHROPIC_AUTH_TOKEN` and restarts the container. Nothing changes.

The generator uses the SDK client for Claude Models on Google Cloud (Anthropic managed), and that client ignores three environment variables:

- `ANTHROPIC_API_KEY`
- `ANTHROPIC_AUTH_TOKEN`
- `ANTHROPIC_BASE_URL`

The client has no environment variable of its own for the credential. To supply one through the environment, use `GOOGLE_APPLICATION_CREDENTIALS`, which belongs to Google's Application Default Credentials (ADC), and set it to the path of a service account key file:

```bash
export GOOGLE_APPLICATION_CREDENTIALS=/secrets/clue-generator.json
```

The base URL has a separate variable that the client does read, `ANTHROPIC_GOOGLE_CLOUD_BASE_URL`. When that is unset, the URL is derived from the project, location and workspace ID.